A platform engineer has been asked whether Claude's desktop app will work with the company's own cloud provider. He would like to try it on one laptop this afternoon, before asking the device-management team to build anything.

Single-machine setup of Claude Desktop on third-party (3P) fits this. Claude Desktop on 3P is the standard app plus a configuration that activates third-party inference mode, and in single-machine setup that configuration is entered directly in the app on one device. It suits an evaluation, a pilot, or an organization that has no MDM.

Once the settings work on his laptop, he rolls them out to the fleet with the delivery model the company chose: the Enterprise Admin Console, an MDM profile, or a bootstrap server. On the MDM path, he can export the tested configuration and deploy it as the profile.